An open-source maintainer wants an agent to work on her project's code, which anyone can already read on GitHub. She has been creating an access token only so that the agent's session can get the repository, and she would rather not manage one.

Managed Agents covers this case from version 2.62.0 (2026-09-10) of the Anthropic Java SDK. That release added support for mounting public GitHub repositories in Managed Agents sessions without an `authorization_token`. After upgrading to 2.62.0 or later, she leaves `authorization_token` out when she mounts her repository. The change was stated for public repositories only, so it should not be assumed for private ones.

The same release also added auto mode tool permissions for Managed Agents, so 2.62.0 is the first Java SDK version to list that permission mode.